**Q: New to this. I have three AWS values: an access key ID, a secret access key and a session token. Where does the third one go when I update a Claude Managed Agents session on Claude Platform on AWS?**

The session token travels in its own request header, `x-amz-security-token`. The other two values go to curl's `--user` option, which supplies the credentials for AWS SigV4 request signing. In Anthropic's example for the Update Session operation (Managed Agents beta), the authentication lines are these:

```bash
--aws-sigv4 "aws:amz:$AWS_REGION:aws-external-anthropic" \
--user "$AWS_ACCESS_KEY_ID:$AWS_SECRET_ACCESS_KEY" \
-H "x-amz-security-token: $AWS_SESSION_TOKEN"
```

The token accompanies the key pair in the same request, and it isn't part of the `--user` value. The request is a POST to `https://aws-external-anthropic.$AWS_REGION.api.aws/v1/sessions/$SESSION_ID`.